**How Authorization endpoint constrains Token endpoint**

**Authorization endpoint** and **Token endpoint** are fields of the Tunnel OAuth configuration for a Claude Enterprise MCP tunnel connector in claude.ai, and the first one partly determines what the second accepts. **Token endpoint** takes a URL on the origin of **Authorization endpoint**, or a URL under `tunnel.anthropic.com`. Any other URL is rejected by the field.